**We ran the Claude Security attack surface analysis, so we can skip the regular scan. It covers the same ground, doesn't it?**

It doesn't. In the Claude Security plugin for Claude Code, a scan is the job that looks for vulnerabilities, and `/claude-security:attack-surface-analysis` doesn't replace it. The analysis examines what an attacker can reach and searches for three other things:

* Code that is reached under the default configuration even though no default feature uses it
* Sensitive code that can be reached before login or without any user action
* Option combinations that silently switch off a security feature

To have your code checked for vulnerabilities, run a scan with `/claude-security` as well.